Confirmation comes first whenever Claude is about to alter a social account through this connector, whether the change is a new Instagram post, a hidden TikTok comment or updated Google Business Profile hours. Each change waits for the user to confirm it before running. That behavior is stated in the Claude marketplace listing for Windsor.ai for Social Media.